Every Monday, Marcus, a design student weighing three different roles, opens a blank notebook page and rebuilds his plan from memory. He wants one page set he can scan weekly.

He can ask Claude for a Career Action Tracker, a forward-looking planning document that Claude builds after analyzing his resume against his target jobs. It can hold a side-by-side gap analysis of the roles, skill-building projects with timelines and status tracking, and semester-by-semester milestones running to graduation. It can also include a networking strategy with target companies and contact angles, a learning roadmap with time estimates and checkboxes, and local resources such as campus services and nearby networking events.

Marcus names those parts in his prompt and specifies the format: "Tight spacing, scannable, built for weekly planning." In Claude Academy's example, Claude delivered the tracker as a DOCX file.